**claude-quickstarts ignores `claude-lock.json`. I'm copying the webhook-demo setup into my team's project, so should I ignore it as well?**

No, commit it. The README for `managed-agents/self-hosted-sandboxes/webhook-demo/` says: "In a project of your own, commit it." The anthropics/claude-quickstarts repository ignores the file for a reason particular to that repository: every reader creates their own resources. `claude-lock.json` is written by `ant apply` and records the IDs of the agent and environment it created. Because it remembers which resources your files became, a later `ant apply .` publishes a new version of the same agent after you edit the agent's file.